An hour of useful context is at stake for a developer building a greenhouse sensor API. One config dump pasted into Claude Code five prompts ago matches a company rule, and the session now rejects everything.

The rejections come from Inference hooks, the Claude Enterprise feature that sends governed requests to the organization's AI security server for a verdict. Each request carries the full conversation, so the dump keeps being resent. In Claude Code the way back is:

1. Run `/rewind`.
2. Select the prompt that first brought the content in, here the one with the dump.
3. If asked, select **Restore conversation**.
4. Edit or clear the prompt that returns to the input field.

Running `/clear` is the alternative, and it starts over. The developer chooses `/rewind` and deletes the dump from the returned prompt before sending it.